**Q: Which startup built an internal marketplace of agents with Claude Code?**

Translucent did, according to its founder and CEO, Jack O'Hara, who was quoted in "The Claude Code guide for startups," dated August 20, 2026. O'Hara said: "Our engineers use Claude Code to spin up an in-house marketplace of specialized internal agents, organized by role, so engineering, delivery, and sales each get tools built for how they actually work." The agents are built by Translucent's engineers for internal use, and the three groups he named each receive tools fitted to their own work. The quote appears under "Share skills," part of the guide's "Everyone ships" principle.